Nineteen skills make up one Claude plugin devoted to ChatGPT Ads. Their subject matter runs from planning a campaign through context hints, creative and budgets, and on to measuring conversions, reporting, feeds and reviewing policy. Automations.app publishes this 19-skill collection, independently of OpenAI, under the name OpenAI Ads Optimizer by Automations.app.